The executive summary in the last version of `narrative.md` closes out an eval hill-climb, the repeated run-change-rerun loop that tunes a Claude-powered app against a fixed eval. It has four parts: **Recommended change**, **Versus baseline**, **Why trust this** and **What else was tried**. The summary does not open the file. The final status table keeps its place at the top of `narrative.md`, and the four parts come after it.